Media that is already reachable at a URL does not need to be uploaded to the Zoom plugin's Node.js transcription proxy. If `req.file` is absent, the proxy takes the value of `file` from the caller's request body, pairs it with the `config` settings object, and posts both to Zoom Scribe's transcribe endpoint with the header `Content-Type: application/json`. The scribe skill calls this the JSON URL form, and it is the `else` branch of the Fast Mode Node Example.

```js
body: JSON.stringify({
  file: req.body.file,
  config,
}),
```